**Q: We buy one part number for two customer programs, and each program has its own quality clauses. I assume supplier-quote-request merges them into a single clause list so suppliers see one set?**

It does the opposite. The supplier-quote-request skill, part of the Claude for Manufacturing plugin in anthropics/claude-plugins-official, attaches the quality clause list to the RFQ package that suppliers quote against. When those clauses vary by customer program on the same part, the skill tells Claude to surface the variation instead of combining the sets. The reason it gives is short: "Merging fails in both directions." The skill's `reference/quality-clauses.md` file covers the clause list and program variation.